**The state file of an eval hill-climbing loop**

Hill-climbing on an eval means improving a Claude-powered app in rounds: run a fixed eval, read the failures, change something, and run again. In the layout used by the `/claude-api hillclimb` workflow, one file, `_state.json`, holds both the state of the loop and the configuration of the report.

```json
{ "current_round": 2, "reps": 2,
  "goal": {"target": "pass", "direction": "higher", "hold": ["cost_usd"]},
  "approve_each_round": false,
  "best": {"round": 1, "test_score": 0.70},
  "train_ids": ["case_01"], "test_ids": ["case_17"],
  "harness_paths": ["eval/run-eval.mjs", "eval/grade.mjs"],
  "metrics": [
    {"id": "pass",      "kind": "binary", "label": "Pass"},
    {"id": "quality",   "kind": "judge"},
    {"id": "verbosity", "kind": "float",  "better": "lower"}
  ],
  "perf_fields": [
    {"id": "cost_usd",  "label": "Cost",    "unit": "$"},
    {"id": "latency_s", "label": "Latency", "unit": "s"}
  ],
  "prices": { "my-custom-model": {"in": 2.0, "out": 8.0} } }
```

The first keys record progress and intent. This loop is in round 2 with two reps (repeated runs of each case), and it aims to raise `pass` while holding `cost_usd`. The train and test splits are listed by case id.

`harness_paths` names the files that make up the eval harness. A companion key, `harness_sha`, is left out above because only the runner writes it, on `--approve-harness`; a person never types or changes it.

Each `metrics` entry has an `id` and a `kind`, such as `binary`, `judge` or `float`. It may add a `label`, or `"better": "lower"` for a metric where smaller values win. When the list is absent, the metrics are inferred from the union of the grade keys found in `results.jsonl`, the file of per-case results.

Finally, `perf_fields` declares performance fields with their labels and units, and `prices` pairs a model name with an input rate and an output rate.